A release engineer has a hook that runs a slow check, and the application hosting his session sometimes decides the silent turn has hung and ends it.

Claude Code 2.1.323 addressed this with a progress heartbeat. While hooks run long in `claude -p` and SDK sessions, Claude Code sends a heartbeat every 30 seconds. Its purpose is to keep a host, such as Claude Desktop, from ending the turn as hung while a hook is still working. The benefit depends on the host: it applies once the host includes this version of Claude Code. For the engineer, the fix is to run his sessions on a host that includes 2.1.323, where a long hook in a `-p` or SDK session produces a sign of progress each half minute.